Task design, one of five areas in an eval health audit, looks at the cases in a Claude API evaluation suite. It covers three things: what each case asks, what counts as a correct answer, and whether the set as a whole can distinguish between the systems being compared. The scaffolding and the scoring are examined under other areas, harness design and grader design.